**Q: I figured a delete call would just come back empty. After I remove a user from an RBAC group with the Claude API, is there anything in the response to parse?**

There is. The Remove RBAC Group Member endpoint, `DELETE /v1/organizations/rbac_groups/{rbac_group_id}/members/{user_id}`, responds with a `DeletedRBACGroupMember` object holding three fields:

- `type`, the deleted object type, which is always `"rbac_group_member_deleted"`
- `rbac_group_id`, a string
- `user_id`, a string

A parser for this response therefore needs those three keys. The endpoint belongs to the RBAC Groups API, available to Claude Enterprise organizations only, and it can't remove members of identity-provider-provisioned groups (source type `"scim"`).